**Which other models understand `between_tools`?**

*We use this on Claude Sonnet 5.5 and need to resend refused calls elsewhere:*

```json
{"thinking": {"type": "between_tools"}}
```

*Who else accepts it?*

No other model does. Only Claude Sonnet 5.5 accepts that thinking type, so your own retry has two options: leave `thinking` out, or set a type that the fallback model accepts.

The choice affects fallback credit. A credit token survives only the first option, and only when the refused request sent `server-side-fallback-2026-07-01`. Switching to another thinking type loses the token. Omitting `thinking` doesn't save it either if the original request lacked that beta. A retry that redeems the credit must also go to `claude-sonnet-5`, the one permitted fallback model for Claude Sonnet 5.5.